**A homemade summary in place of early turns**

To shorten a lengthy chat with Claude Sonnet 5.6, a model with preserved thinking, a developer swaps the oldest turns for a summary and resends the recent ones as they were. The thinking blocks in those recent turns now follow different content than they were written for. Trimming or collapsing old turns creates the same mismatch. Either stripping the thinking from the retained turns or having the Claude API produce the summary addresses the conflict with the prefix check.